**Lab exercise: measure Claude before you write the Skill**

*Objective:* prepare evaluations for an Agent Skill, a set of instructions in a `SKILL.md` file that Claude reads when a task makes it relevant. Do not write extensive instructions yet. Long documentation produced before any evaluation risks describing imagined problems and requirements that never materialize.

*Part 1: find gaps.* Give Claude representative PDF tasks with no Skill loaded. Write down each specific failure and each piece of missing context.

*Part 2: build scenarios.* Create three scenarios that test those gaps. Anthropic's sample evaluation shows a shape you can follow:

```json
{
  "skills": ["pdf-processing"],
  "query": "Extract all text from this PDF file and save it to output.txt",
  "files": ["test-files/document.pdf"],
  "expected_behavior": [
    "Successfully reads the PDF file using an appropriate PDF processing library or command-line tool",
    "Extracts text content from all pages in the document without missing any pages",
    "Saves the extracted text to a file named output.txt in a clear, readable format"
  ]
}
```

The `skills` field names the Skill, `query` carries the task, `files` lists the inputs, and `expected_behavior` is a simple rubric describing a correct result.

*Part 3: record a baseline.* Measure Claude's performance without the Skill. This is the second Skill-free run, and it supplies the reference point for later comparisons.

*Part 4: write and compare.* Add only enough instructions to close the gaps and pass the evaluations. Run them, compare with the baseline, and refine.

*Equipment note:* there is currently no built-in way to run these evaluations. You can create your own evaluation system, and its results are your source of truth on how effective the Skill is.